**Q: I'm new to this. If Claude calls our internal API with a bearer token through Claude Tag's self-hosted Agent Proxy, does Anthropic see that token?**

Not through the check, if the token is in the `Authorization` header. The self-hosted Agent Proxy is a public beta proxy you run for sessions in a self-hosted environment, and it sends Anthropic a check describing a session's HTTP or HTTPS request before forwarding it. It removes the session's `Authorization` header and `Proxy-Authorization` before that check. Anthropic receives the name `Authorization` but not its value. When the proxy forwards the header, it sends it only to the request's own host.

A credential for the session still reaches Anthropic, in its own field of the check. Keys in other headers are included by default.